An admin might expect that blocking credential minting on a Claude Tag Google Cloud connection would also stop Claude from obtaining its own Google credential, or that the allowed hosts must cover the token exchange. Neither is the case. Leaving **Block requests that mint new credentials** selected and listing only the API hosts Claude needs doesn't interfere with exchanging the identity token or acting as the service account, since both steps run inside Agent Proxy.